**Six Prompting Anti-Patterns Compared**

Prompts tend to collect instructions that patch a model's weaknesses, and those instructions can drift out of step with what the latest Claude models can do. Anthropic's article "Reducing cost and improving performance with Claude Platform" (Lance Martin, September 8, 2026) names removing them during an upgrade to frontier Claude models as one of three ways many applications can cut cost without losing performance. The other two are maximizing the prompt cache hit rate and calibrating effort to the task. Anthropic describes six anti-patterns for frontier Claude models:

| Anti-pattern | Example | Risk with frontier Claude models |
|---|---|---|
| Verification rituals | "double-check your work", "verify twice before responding" | Often taken literally, which can waste tokens |
| Thoroughness and emphasis boosters | "Be maximally thorough", "CRITICAL: YOU MUST ALWAYS…" | Can lead to verbosity and extra tool calls |
| Mandatory procedures and scratchpad scaffolds | "think step by step in a scratchpad" | Can stack on top of native reasoning and use unnecessary tokens |
| Stale examples | Few-shot examples tuned to an older model's failure modes | Can teach the model to imitate long reasoning chains on requests that do not need them |
| Contradictory rules | "always refund within policy" vs. "never issue refunds without escalation" | Can be followed more literally, degrading performance, because frontier models are better at instruction following |
| Dated configuration | Manual thinking budgets | Can be rejected by Claude Platform after the upgrade |

The claude-api skill, which holds Anthropic's guidance on all three fixes, has a command that watches for these patterns. In Claude Code, run `/claude-api prompt-audit` against prompts, skills or tool descriptions. The audit spans the whole working directory, from application code calling the Claude API to Claude Code configuration such as CLAUDE.md or skills.